**At what point do I find out if Claude's reasoning in the recent turns made it through compaction? I've been staring at the summary response and see nothing.**

You won't see it there. The response to a Claude API compaction request (beta, header `compact-2026-09-04`) is silent about thinking in kept turns, meaning the turns you place after the compaction block. The answer arrives with the first request after you swap the block in.

Send that request to a model that runs the prefix check, such as Claude Fable 5.1, with the `thinking-binding-controls-2026-08-01` beta header and `thinking.block_binding.prefix_mismatch_behavior` set to `"error"`. If it returns 200 and `input_transformations` is an empty array, no thinking block failed the check and none was dropped. A 400 saying a block is bound to a different conversation means one failed.